To see every table in a PostgreSQL schema, sorted by name and labeled with its type, an analyst with a connected warehouse can run the query below.

```sql
SELECT table_name, table_type
FROM information_schema.tables
WHERE table_schema = 'public'
ORDER BY table_name;
```

The `WHERE` clause restricts results to the `public` schema, and the two returned columns are `table_name` and `table_type`. Anthropic's Data Analyst plugin, in the knowledge-work-plugins repository, gives this as the table-listing pattern of its `/explore-data` skill, which profiles datasets.